Two costs compete when a session has pauses: the premium for writing to the 1-hour prompt cache, and the sum of the keep-alive requests (`max_tokens: 0` calls on the unchanged prefix) that hold a 5-minute cache open. In Anthropic's tests the premium was the bigger expense, except when pauses lasted 45 minutes and the keep-alives outgrew it. The reason lies in pricing: cache writes carried the standard multipliers, while re-reading the prefix cost only 0.025x the input price. That read multiplier is Claude Fable 5.1's, and cache read prices vary by model.